# Code review: a token response for Claude Managed Agents

A team runs an MCP server at `https://mcp.example.com/mcp` and has added support for workload authorization grants (beta, available by request). These grants are JWTs that Anthropic sends to a token endpoint on behalf of an agent in Claude Managed Agents. The pull request returns this body once the grant has passed verification:

```json
{
  "access_token": "eyJhbGciOiJSUzI1NiIs...",
  "token_type": "Bearer",
  "scope": "tickets:read"
}
```

Its description adds that the token has no audience restriction, and that a later change will issue refresh tokens.

**Missing lifetime.** The body leaves out `expires_in`. Always send it, since it lets Anthropic renew the access token before the token lapses.

**Refresh tokens.** Drop the planned change. Anthropic renews by signing a new grant, and the server shouldn't hand out a refresh token in this flow.

**Audience.** Restrict the token's audience to the request's `resource` parameter, here `https://mcp.example.com/mcp`.

**Two different lifetimes.** One comment asks whether the access token must last 45 seconds. That number describes the grant, which expires no later than 45 seconds after issue and whose `iat`, `nbf`, `exp` and `jti` claims (issue time, not-before time, expiry time and unique ID) come from Anthropic. The access token's lifetime is what the server reports in `expires_in`.

The corrected response adds the lifetime:

```json
{
  "access_token": "eyJhbGciOiJSUzI1NiIs...",
  "token_type": "Bearer",
  "expires_in": 300,
  "scope": "tickets:read"
}
```